Sending a Claude model a `thinking.type` value that it doesn't accept produces a 400 error from the Messages API. The failure can be foreseen without a trial request. Look the model up in the Models API and check whether the intended value, `disabled` or `between_tools`, has `supported` set to `false`, since any value flagged that way is rejected. These per-value flags live in the model's `capabilities.thinking.types` entry, which is meant to be read before the request that turns off thinking goes out.